**We run Claude Code through Bedrock. project-artifact should work the same there, shouldn't it?**

It won't, because the tool it depends on is missing there. Anthropic's project-artifact plugin requires Claude Code's built-in `Artifact` tool, which it uses to publish status pages, and that tool needs a claude.ai login. Sessions on Bedrock don't have it, and the same goes for sessions on Vertex or on an API key. Check your plan as well: the plugin's README says Claude Code Artifacts are available in beta on Team and Enterprise plans.